**Sending QuickDesign designs to Meta as paused ads**

PAUSED is the state in which QuickDesign designs arrive when they are turned into Meta ads from the command line. Publishing runs as a job, and its progress can be polled by job id with `publish-status <jobId>`. The command that does the publishing is `publish --account … --page … --design … [--wait]`, and both belong to the `meta` group of the QuickDesign CLI, `@quickdesign/cli`.